**Keeping cache reads when a turn adds many content blocks**

When a Messages API turn brings in 20 or more content blocks, such as 25 documents, the previous turn's cached text lands outside the last 20 blocks that the API searches. The remedy is another point to check from, normally Claude's previous reply. The user's previous message is the right spot when that reply alone has 20 or more blocks, for instance from many citations. That point is an additional `cache_control` marker. One-hour markers must precede five-minute ones, so an app on the one-hour cache gives it this value:

```python
{"type": "ephemeral", "ttl": "1h"}
```